Before Claude can populate a 3-statement financial model from a template, it needs to know which template to use. Anthropic's Claude for Financial Services repository settles this with a two-part instruction: "If a file path is provided, use it as the template. Otherwise ask the user for their model template." A user can therefore pass the template's path as an argument, or leave it out, in which case the instruction has Claude request the template. This rule belongs to the financial-analysis plugin's `3-statement-model` command, whose argument hint is:

```yaml
argument-hint: "[path to template file]"
```